A value like `system:serviceaccount:inference:inference-worker` tells Claude Workload Identity Federation (WIF) which Kubernetes identity a token belongs to. After the prefix `system:serviceaccount:` comes the namespace, here `inference`, followed by a colon and the service account name, here `inference-worker`. The general form is `system:serviceaccount:<namespace>:<service-account>`. Kubernetes places this string in the `sub` claim of the projected service account token, the JSON Web Token that the cluster signs for the pod.